The working folder in Claude Cowork is the folder that a user points Claude at. It defines the boundary of Claude's file access: what Claude can read, what it can write, and what it can delete once the user confirms the deletion. Because this one choice sets the reach of all three kinds of action, picking the folder is the safety step with the most leverage when working in Cowork.